Gate 1 of the QuickDesign skill, the plan summary that precedes paid generation, still fires in Claude Code's auto mode but no longer blocks. The skill (anthropics/claude-plugins-community) compresses it to three steps. Claude emits the full plan summary as text before the bash call. It then invokes the generation immediately, in the same turn. The user reads the plan while the job runs, about 1-3 minutes for a Seedance video segment, and can kill the background task if the plan was wrong.